A team that wants pull request approvals to follow written rules can put an approval policy in its GitHub repository as a file. In Anthropic's Claude Ship, announced in beta on November 23, 2026, one agent applies that file and is designed to give approval only to changes the policy permits. The agent, in public beta at launch, is called Claude Approvals.